`max_tokens` at the top level of a Messages API request limits only the executor model's output when the beta advisor tool is in use. It places no bound on the sub-inference run by the advisor, the stronger model that the executor consults. A separate `max_tokens` on the advisor tool definition (type `advisor_20260301`) caps advisor output directly. Any task budget applied to the executor is likewise separate: advisor tokens do not draw from it.